**Q: Price list for 1-hour cache writes on Claude, by model?**

Writing to Claude's prompt cache with the 1-hour lifetime costs 2 times the base input price. Per million tokens:

| Models | 1-hour cache write |
| --- | --- |
| Claude Fable 5.2, Mythos 5.2 | $16 |
| Claude Fable 5.1, Mythos 5.1, Fable 5, Mythos 5 | $20 |
| Claude Opus 5.6, Opus 5.5 | $8 |
| Claude Opus 5, 4.8, 4.7, 4.6, 4.5 | $10 |
| Claude Sonnet 5.6, 5.5, 5 | $4 |
| Claude Sonnet 4.6 | $6 |
| Claude Haiku 4.5 | $2 |

Claude Mythos 5.2, Mythos 5.1 and Mythos 5 have limited availability. The 1-hour duration is the alternative to the default 5-minute lifetime.